**"Research lead": what its prompt reserves and what its description offers**

"Research lead", the `claude-opus-5-6` coordinator of a Claude Managed Agents (beta) research session, is prompted to keep two tasks: verification and the final synthesis. Copies of itself, available through the `{"type": "self"}` roster entry, are limited to demanding sub-analyses. Both points appear in the text given to the Python SDK's `client.beta.agents.create`.

`description`:

```text
Plans and synthesizes research. A copy can be spawned to own one large sub-analysis.
```

Last sentence of `system`:

```text
Keep verification and the final synthesis for yourself; spawn a copy of yourself only for a sub-analysis that needs your full capability.
```